# Design note: a document-review lead with mixed models

**Platform.** Claude Managed Agents (beta) through the Python SDK on the Claude API. The design relies on the `multiagent_20261001` type and an advisor model, neither of which Amazon Bedrock provides.

**Goal.** A lead agent on `claude-opus-5-6` reviews large document sets through workflow runs, which are background programs that coordinate many agents. Some of the reading should run on `claude-haiku-5-5`.

```python
lead = client.beta.agents.create(
    name="lead",
    model="claude-opus-5-6",
    tools=[{
        "type": "agent_toolset_20260401",
        "configs": [
            {"name": "web_search", "enabled": False},
            {"name": "web_fetch", "enabled": False},
        ],
    }],
    multiagent={
        "type": "multiagent_20261001",
        "workflows": {
            "type": "enabled",
            "predefined_agents": [{"type": "agent", "id": reader.id}],
        },
        "subagents": {
            "type": "enabled",
            "predefined_agents": [{"type": "agent", "id": checker.id}],
        },
        "advisor": {"type": "enabled", "model": "claude-opus-5-6"},
    },
)
```

Here `reader` and `checker` are agents created earlier, with `reader` on `claude-haiku-5-5`.

**Why `reader` is predefined.** Inline agents, which the workflow defines itself, inherit the model of the session's agent. If we listed nothing, the workflow would define all of its agents on `claude-opus-5-6`. Listing `reader` in `workflows.predefined_agents` makes the second model available, and a run can use listed agents, inline agents, or both.

**Why all three settings appear.** They share one block and toggle separately. `workflows` and `subagents` are on by default and accept up to 20 listed agents each. `subagents` also covers agents that the lead defines itself. `advisor` is off by default and takes a `model` in place of a list.

**Why the web tools are off.** The review doesn't use the web, so `web_search` and `web_fetch` are disabled.

**Maintenance rule.** In updates that keep this block type, a setting sent with a changed `type` replaces the stored one, and its unsent fields fall to defaults. Each object must include `type`, and an enabled `advisor` must include `model`.